Lena builds internal tools for a furniture manufacturer. Her Next.js app uses the `app/` folder, and she needs a server address that the browser can call to get a signed pass for a design review video session.

The Zoom plugin for Claude, part of Anthropic's knowledge-work-plugins repository, solves this in its App Router example with the Zoom Video SDK signature route `app/api/signature/route.ts`. The file exports an async `POST` function, reads `topic` and `role` from the JSON body, signs a JWT (the session token) on the server, and returns it:

```typescript
// app/api/signature/route.ts
import { NextRequest, NextResponse } from 'next/server';
import KJUR from 'jsrsasign';

export async function POST(request: NextRequest) {
  const { topic, role } = await request.json();
  // build header and payload, then sign with KJUR.jws.JWS.sign
  return NextResponse.json({ signature });
}
```

Lena's page then sends a POST request to `/api/signature` and reads `signature` from the response.